Key hash `1dff5fe4` is the selector for the current signing key of the Access Transparency log (beta, Compliance API). A key hash is the 4-byte value that matches a key to a signature line on a checkpoint, the log's signed commitment to its entries. The key behind this hash uses the algorithm `ecdsa_p256_sha256` and has been signing since 2026-08-17. Its full SHA-256 fingerprint is:

```text
1dff5fe420d49743fe444a04fc17f818eea856699dec2ebbc24df15602c74a58
```